**Recording a new oven as a long-term purchase**

Marcus does the accounts for a bakery that has bought a commercial oven. He wants to record it as equipment whose cost is spread over the years it is used, not as a one-time expense. The bakery's books are in DualEntry.

The Claude marketplace listing for the DualEntry plugin says it can capitalize fixed assets with full depreciation schedules, which is what Marcus needs. Its fixed-asset tools are `create_fixed_asset`, `preview_fixed_asset_schedule`, `get_fixed_asset_schedule`, `patch_fixed_asset` and `delete_fixed_asset`. Two further tools deal with depreciation books: `get_depreciation_book` and `list_depreciation_books`.

Going by those names, the set covers previewing a schedule, creating the asset, retrieving its schedule, and changing or deleting it. What Marcus can do with them is governed by his existing DualEntry role and permissions.